**Readable at once, or never through the grant**

Two kinds of newly created item on Windows have a fixed outcome inside the sandbox. A file or folder that appears within a directory granted whole is readable straight away, since that directory carries a single inheriting entry. A fresh directory absent from the list of readable locations does not become readable by way of the grant at any point. Both rules come from the user-profile read grant of the Anthropic Sandbox Runtime (srt), whose Windows support is in alpha.